A veterinary clinic's developer schedules her new eval of a Claude-powered appointment-reminder writer to run before she has ever launched it by hand. It stops immediately with exit code 2.

Nothing is broken. The eval runner came from `runner-scaffold.mjs` in the Claude API skill (`/claude-api build-eval`), which has a harness-integrity gate, and that gate makes the very first run exit 2 until the harness is approved. She clears it by running the script once herself:

```bash
node runner-scaffold.mjs --approve-harness
```

That run records a sha of the runner, of any lockfile beside it or in the directory it is run from, and of the files listed in `_state.json.harness_paths`. The flag belongs to the human user. A coding agent that built the eval must leave it for her to pass.